Two failures hit a grant-writing assistant in one week. After the first, its background research kept going. After the second, everything in progress ended at once. The developer wants to know which to plan for.

Both happen in Claude Managed Agents (beta, header `managed-agents-2026-04-01`) with async tools, where the agent calls tools from scripts. After most stops, such as a refusal or `billing_error`, scripts stay open with no time limit, and runtime accrues while they work. An interrupt ends them.

Some errors aren't stops. At those, the server ends the thread's scripts and closes their calls. Examples are a `session.error` ending the turn because of an Anthropic safety check, an `exhausted` error because the thread isn't allowed to run or use its model, and, on a subagent's thread, an `exhausted` error over an image, document, URL or file the Messages API can't accept. Closed calls have results with `is_error` set to `true`.